Halfway through reorganizing level files, a game studio's agent goes quiet, and the Ruby script only prints messages. The agent's toolset in Claude Managed Agents uses `permission_policy: {type: "auto"}`. Under this `auto` policy a tool call can pause for the developer's approval, and the loop that reads the session's event stream has to answer it.

A paused call arrives as a tool-use event whose `evaluated_permission` is `:ask`. In the Ruby SDK (`client.beta`), with `stream` opened by `client.beta.sessions.events.stream_events(session.id)`:

```ruby
stream.each do |event|
  case event.type
  in :"agent.tool_use" | :"agent.mcp_tool_use"
    if event.evaluated_permission == :ask
      client.beta.sessions.events.send_(
        session.id,
        events: [{
          type: "user.tool_confirmation",
          tool_use_id: event.id,
          result: approve(event) ? "allow" : "deny"
        }]
      )
    end
  else
    # other event types
  end
end
```

The studio writes `approve` itself, either asking a person or applying its own rule.